**Q: My MCP app widget looks fine with three rows of results, but with thirty the bottom gets chopped off inside the chat. What am I missing?**

Most likely the `autoResize` option on the `App` class from `@modelcontextprotocol/ext-apps`. Without it, the iframe that the host mounts for your widget has a fixed height, and tall renders get clipped. Setting `autoResize: true` wires up a `ResizeObserver` that emits `ui/notifications/size-changed`, which lets the host iframe's height track your rendered content.

```js
const app = new App(
  { name: "MyWidget", version: "1.0.0" },
  {},
  { autoResize: true },
);
```

The `build-mcp-app` skill in Anthropic's `mcp-server-dev` plugin advises setting it for any widget whose height depends on data, and a results list of varying length is such a case.